Open outcomes that haven't finished by the time self-hosted Claude Managed Agents is upgraded from 0.16.0 or earlier never receive a verdict, so wait for them first. Releases after 0.16.0 removed the feature. Clients now describe the task to the agent with a `user.message` event, and the event that used to define an outcome, `user.define_outcome`, is answered with a `400` error.